**The rule for idles a client triggers itself**

A self-triggered idle is a `session.status_idle` that results from the client's own request to a Claude Managed Agents (beta) session using dynamic workflows. Its handling depends on recent history. If a workflow run ended since the last idle that counted, the client skips this idle and waits for the next one. After an interrupt the bar is higher: only an idle that follows the client's next `user.message` or `user.define_outcome` counts. If no run ended in that span, the idle is handled as any other would be.